After learning that `claude-code-plugins` is reserved, a hobbyist developer tries a workaround for his plugin catalog: he swaps the hyphens for dots and names it `claude.code.plugins`.

In Claude Code v2.1.280 or later, that plugin marketplace can't be added. Claude Code treats a name as another spelling of a reserved name when it differs only by a trailing dot, or by a symbol other than an underscore in place of a hyphen. `claude.code.plugins` therefore counts as `claude-code-plugins`, and adding the marketplace fails with a message of this form:

```text
is another spelling of "<reserved>", a reserved marketplace name
```

A marketplace that is already registered under such a spelling stops loading as well. The developer needs different words rather than different punctuation, so he sets the `name` key in `marketplace.json` to `ravi-terminal-helpers`.